At an insurance-quoting startup, the habit is to put every Kubernetes object, Secrets included, into the manifests that Argo CD manages. A developer deploying a Claude Enterprise MCP tunnel plans to do the same with its credentials.

Two Secrets are exceptions. The first holds the setup token, the Owner-issued token that lets the stack's setup component add a certificate authority (CA) to the tunnel. It stays out of the Application's manifests because the setup component runs before Argo CD applies them. The developer creates that Secret, `tunnel-setup`, beforehand with `kubectl`.

The second matters with the **Your own CA** option. The `tunnel-ca` Secret, which holds `ca.crt` and `ca.key`, also stays out of the manifests so that an Argo CD prune can't remove it.